# How to list a project tag key's values with curl

These steps make a first call to List Project Tag Values, the Claude Admin API endpoint that returns the values on a tag key's list. The Admin API for project tags is a beta for eligible Claude Enterprise organizations, so the steps apply only there.

1. **Get the right credential.** The endpoint accepts an organization-level Admin API key that has the `read:project_tags` scope. Store it in `ANTHROPIC_API_KEY`.
2. **Pick the tag key.** Put its ID in `PROJECT_TAG_KEY_ID`. Tag key IDs begin with `tkey_`, and the ID goes into the URL path as `project_tag_key_id`.
3. **Add the beta header.** Each request needs `anthropic-beta: ce-project-tags-2026-10-09`. With curl you write it yourself, whereas the SDKs and the `ant` CLI send it on your behalf.
4. **Send the GET request.**

```bash
curl https://api.anthropic.com/v1/organizations/apps/project_tag_keys/$PROJECT_TAG_KEY_ID/values \
    -H 'anthropic-version: 2026-10-21' \
    -H 'anthropic-beta: ce-project-tags-2026-10-09' \
    -H "Authorization: Bearer $ANTHROPIC_API_KEY"
```

The call is a `GET` on `/v1/organizations/apps/project_tag_keys/{project_tag_key_id}/values`, and the key travels as a bearer token in the `Authorization` header. A successful response lists the values sorted by their lower-case form.

If a `404` comes back, look at step 3 first. A request that omits the beta header returns `404`. The same status is returned when the organization doesn't have access to project tags, so a `404` on a request with the correct header may mean that access is missing.